**Q: My job runner calls `agents.create()` at the start of every Claude Managed Agents run so the config is always fresh. That's the safe pattern, right?**

It's a mistake. In Managed Agents, `agents.create()` is a setup step that you run once. Calling it on every invocation piles up orphaned agents and adds creation latency to each run with no benefit.

Split setup from runtime. Create the agent in a setup script or behind a guard such as Python's `if agent_id is None:`, then persist the returned `agent_id` somewhere such as a config file, an environment variable or a secrets manager. Each run loads that stored ID and calls `sessions.create()`. Your hot path should create sessions only. When the config needs to change, update the existing agent with `POST /v1/agents/{id}`.